**Q: Claude apps gateway on Fargate: what goes in the task definition?**

The AWS worked example for Claude apps gateway, the private endpoint for Claude Code sessions, uses family `claude-gateway`, `awsvpc` networking, `cpu` `"1024"`, `memory` `"2048"`, X86_64 Linux, and separate execution and task roles. Its one container, `gateway`, exposes port 8080 and logs through `awslogs`. This version leaves out the container's `secrets` array, which you must add with the three Secrets Manager ARNs:

```json
{
  "family": "claude-gateway",
  "networkMode": "awsvpc",
  "requiresCompatibilities": ["FARGATE"],
  "cpu": "1024",
  "memory": "2048",
  "runtimePlatform": { "cpuArchitecture": "X86_64", "operatingSystemFamily": "LINUX" },
  "executionRoleArn": "arn:aws:iam::<account-id>:role/claude-gateway-execution",
  "taskRoleArn": "arn:aws:iam::<account-id>:role/claude-gateway-task",
  "containerDefinitions": [
    {
      "name": "gateway",
      "image": "<account-id>.dkr.ecr.<region>.amazonaws.com/claude-gateway:<version>",
      "portMappings": [{ "containerPort": 8080 }],
      "logConfiguration": {
        "logDriver": "awslogs",
        "options": {
          "awslogs-group": "/ecs/claude-gateway",
          "awslogs-region": "<region>",
          "awslogs-stream-prefix": "gateway"
        }
      }
    }
  ]
}
```

Save it as `claude-gateway-task.json` and register it:

```bash
aws ecs register-task-definition --cli-input-json file://claude-gateway-task.json
```

It is an example for customer-managed infrastructure, not a supported production deployment.